**Slack threads as Claude Tag sessions**

A Claude Tag session starts when someone tags `@Claude` in a Slack thread with a task. Each reply in that same thread continues the session. Claude Code's `--continue` and `/resume` have no role here, because there is nothing to run in order to pick the work back up. The session remains attached to the thread it started in.